**Should I delete mid-conversation `system` messages for a Claude Sonnet 5 retry?**

*After a refusal I'm retrying on Sonnet 5. My `messages` array has `system` messages in it. Purge them from storage and redeem the credit?*

No on both counts. Claude Sonnet 5 doesn't support `system` messages inside `messages`, so they must be absent from the retry that you send. Filter them out of that one request only, and keep them in your stored conversation history.

The fallback credit token stays out of the retry too. For a conversation like yours, a retry on Claude Sonnet 5 omits the `system` messages and sends no token.